**The cost of a stricter plugin review job**

Widening a Claude Enterprise plugin review brings more coverage along with known side effects. Flagging whatever lacks a completed scan can put the entire inventory in the queue if content scanning is off. Flagging everything outside the lowest reach category pulls in `privileged` plugins, unclassified (`null`) ones and future values, but it still depends on a stored figure that may be understated for older versions. In Plugins API fields, the tests are `content_scan` or `content_scan.assessment` equal to `null`, and `reach` not equal to `contained`.